Timeout prevention in programmatic tool calling rests on two practices. This Claude API feature has Claude call your tools from code in a code execution container (`code_execution_20260120` or later), and a pending call raises a `TimeoutError` if its result does not arrive within about 4 minutes. First, implement timeouts for your own tool execution. Second, consider breaking long operations into smaller chunks.